A museum audio-guide service writes exhibit narration with Claude for about forty museums. Its per-museum usage looks too low, and the developer finds why: the code attaches a museum's identifier only when that museum is paying.

Linked billing, a Claude Platform OAuth beta on the Claude API, expects the identifier on every request. A user profile is your record of one customer, and it holds the connection that the customer approved. Your back end makes each call as your own operator service account and puts the profile's ID in the `anthropic-user-profile-id` header. That header adds the request to the profile's usage whether the museum or the service pays. The SDK sets it from its user profile parameter, which is `user_profile_id` in Python:

```python
import anthropic

client = anthropic.Anthropic()

message = client.messages.create(
    model="claude-opus-5-6",
    max_tokens=1024,
    messages=[{"role": "user", "content": "Narrate the fossil hall."}],
    user_profile_id="uprof_01HV9Z",
)
```